The content mapping workflow of the pitch-deck skill, set out in the Content Mapping Reference in Anthropic's anthropics/financial-services repository (Pitch Agent plugin), starts with an inventory of all available source data. The list covers market size figures and ranges, growth rates (CAGR, or compound annual growth rate, and YoY, year over year), company names and descriptions, segment definitions, financial metrics, source citations and dates, and footnote content. The data is then matched to the template in a table whose columns are Template Section, Required Data and Source Location.